**Q: Added the `text_editor` tool to my Claude API request, Claude asked for an edit, and the file on disk never changed. Broken?**

Nothing is broken. Claude requested the edit and is waiting for your code to carry it out. `text_editor` is a client tool, as is `bash`. Anthropic defines the schema for both, but the execution happens in your application, exactly as it does for a tool you wrote from scratch.

The response comes back with `stop_reason: "tool_use"` and one or more `tool_use` blocks describing what Claude wants done. Your program has to read each block, perform the file operation or shell command, and return the outcome in a `tool_result` block. Until it does, the file stays as it was.